**Q: What does a full request look like when I want to ask Claude something about a picture using the Anthropic Python SDK?**

Build one user message whose `content` list has the image block first and a text block with your question after it, then pass the list to `client.messages.create`. This follows the Claude Cookbook notebook "Best practices for using vision with Claude" (May 8, 2024), which sets `max_tokens=2048` and calls `claude-opus-5-5`:

```python
import base64
from anthropic import Anthropic

client = Anthropic()
MODEL_NAME = "claude-opus-5-5"

with open("nine_dogs.jpg", "rb") as image_file:
    image_data = base64.b64encode(image_file.read()).decode("utf-8")

message_list = [
    {
        "role": "user",
        "content": [
            {
                "type": "image",
                "source": {
                    "type": "base64",
                    "media_type": "image/jpeg",
                    "data": image_data,
                },
            },
            {"type": "text", "text": "How many dogs are in this picture?"},
        ],
    }
]
response = client.messages.create(model=MODEL_NAME, max_tokens=2048, messages=message_list)
```